**Review comments on a project README about MCP skills**

A contributor submitted this paragraph for a project that works with agent skills (structured instructions for agent workflows) over the Model Context Protocol (MCP):

```text
Skills support is still a draft idea, defined by SEP-2076.
We follow the extension called "mcp-skills".
Changes to it are not recorded anywhere in particular.
```

**Line 1: wrong status and wrong proposal.** The Skills Extension proposal is SEP-2640, and it is Final. SEP-2076, "Agent Skills as a First-Class MCP Primitive", played an earlier role. Discussion of it raised open questions about whether existing MCP primitives suffice or what conventions to standardize, and the Skills Over MCP Working Group emerged from that discussion. The group now concentrates on implementation support, interoperability, and evolution of the published extension.

**Line 2: wrong name.** The official extension's identifier is `io.modelcontextprotocol/skills`. The working group maintains it on GitHub in modelcontextprotocol/ext-skills.

**Line 3: incorrect.** Extension changes are tracked in a decision log, kept at `docs/decisions.md` in the same repository. Related changes to the core MCP protocol are proposed through the SEP process, to which numbered proposals such as these two belong.

Suggested replacement:

```text
We follow the official MCP Skills extension, io.modelcontextprotocol/skills
(SEP-2640, Final), maintained in modelcontextprotocol/ext-skills.
Extension changes are tracked in that repository's decision log,
docs/decisions.md. Related core protocol changes go through the SEP process.
```